**My manager wants to know what terms cover letting users log in to our app with their Claude account. Is this a finished, generally available feature?**

It isn't finished yet. Anthropic offers signing in with Claude as a Beta Service, which means prerelease software. Two sets of terms apply: your agreement with Anthropic (the Commercial Terms of Service are one example) and the Service Specific Terms.

The beta label has practical consequences. Endpoints, parameters and behavior can all change while the beta lasts, so something you integrate today, such as the `idp_hint=claude` parameter used in connector sign-up, may work differently later. Anthropic also warns that the feature might not be suitable for production use, which your manager should weigh before approving it.